A skill that an owner uploads in Claude's organization settings is immediately provisioned to all users, so any flaw in it reaches the whole organization at once. On Team and Enterprise plans, where organization-wide skill management is available, an owner can catch such flaws earlier by putting the skill on their personal account first and confirming that it behaves as intended. Only after that check does the owner distribute it to everyone. This practice is called testing skills before provisioning.